Noor's team has a long list of ways to speed up their Claude API support agent, and testing every mix of them would exhaust the budget. The Claude Cookbook's Latency Optimization guide (November 2, 2026) narrowed the same kind of list before testing.

It sorted the levers into three groups: those with no negative impact on cost or accuracy, those that didn't fit the use case, and those that needed further testing. Its method is then to run every combination of the shortlist and let each product pick the fastest setting that clears its quality bar.

Each product had its own speed metric. The phone line used p90 (90th percentile) time to first token, or TTFT, the wait for any response. The chat agent used p50 (median) time to last token, or TTLT, the wait for the whole response. Noor can follow the same steps with her own eval.